**Q: Embedding eval results as JSON in a script tag on my custom Claude hillclimb page. Gotchas?**

Two. First, when you serialize the JSON into the `<script>` block, write each `<` character as `\u003c`. Second, put values on the page with `textContent`; `innerHTML` is off limits. The reason is that a page built beyond the builder's `report.html` treats everything read from disk, including transcripts and model output, as data that must never become markup.

In the JavaScript build script:

```js
const json = JSON.stringify(data).replace(/</g, "\\u003c");
```

In the page's browser JavaScript:

```js
cell.textContent = row.content;
```

The JSON still parses to the same strings, since `\u003c` is the JSON escape for `<`.